**What an Owner should have in hand before opening the dialog**

Someone adding a tunneled MCP server in claude.ai has to enter an address and make authentication choices, and those answers come from the engineer. For a Claude Enterprise MCP tunnel, that person is an Owner or Primary Owner, who should wait until the engineer has sent the connector URL, named the authentication settings to choose, and passed along any OAuth client ID. With these supplied, the custom connector can be created.